A status bar that overwrites itself on every `thinking_delta` would go blank when it meets an event such as this one:

```sse
event: content_block_delta
data: {"type":"content_block_delta","index":0,"delta":{"type":"thinking_delta","thinking":""}}
```

Events with an empty `thinking` string should be skipped, which leaves the latest real line on screen. The real lines come one per delta, each ending in `\n`. They are thinking titles, the Claude Messages API beta status lines that a streamed request gets with `display: "titles"` and the `thinking-display-titles-2026-12-01` beta.